Claude Platform on AWS applies a retention period of up to 28 days to Sealed Safety Data under Enterprise Frontier Safeguards (EFS), a beta feature. Sealed Safety Data means prompts, responses, and model reasoning encrypted in Anthropic's format, written to storage that the customer provides. The 28-day limit is counted from the time the customer sends the request.